"Check for refusals" and "Ask the customer" are the steps that precede moving a customer's requests off Enterprise Frontier Safeguards (EFS) on Claude Platform. In the first, the platform reviews how customers without EFS are served, since the workspace without EFS can also refuse a customer's requests once their approval ends. The second applies when the customer holds their own bucket: the platform asks them before it moves any of their traffic.